**Working with session files from the command line**

Running session commands from a terminal against a self-hosted Claude Managed Agents server takes two betas when files are involved. One is for the preview Files API, and the other is for Managed Agents. SDK session calls add the Managed Agents beta automatically, but with the `ant` CLI you supply it yourself as `--beta managed-agents-2026-04-01`. The files beta, which is meant only for your server and is refused by the hosted service, uses the same option: `--beta self-hosted-files-2026-12-09`.